StubHub's AI virtual assistant, which is powered by Claude, handles an increasing share of customer issues end-to-end, according to Anthropic's case study of the ticket marketplace. Its work includes tracking orders, retrieving event information, assisting with ticket access and resolving policy questions. The case study says the assistant supports customers in any language around the clock.